# Design note: where data goes in Claude's age verification

Anthropic may ask a user of Claude, its consumer product, to verify that they are 18 or over. Depending on the method, this can involve a selfie, images of an identity document and biometric information. The process divides the handling of that material between the verification provider and Anthropic.

## The provider's role

The check is performed by a third party, either Yoti or Persona. Both companies are age verification providers that are independently audited for compliance with the SOC2 standard. Once the user's age has been checked, the provider deletes the selfie, the document images and any biometric information.

## Anthropic's role

Neither the user's ID nor their image is stored by Anthropic. What Anthropic retains is the result of the check together with details about it, and those details can include which verification method was used.

## Summary by data type

| Data | What happens to it |
|---|---|
| Selfie | Deleted by the provider after the age check; not stored by Anthropic |
| Document images | Deleted by the provider after the age check; not stored by Anthropic |
| Biometric information | Deleted by the provider after the age check |
| Result of the check | Kept by Anthropic |
| Details about the check, which can include the method used | Kept by Anthropic |

It would therefore be inaccurate to say that nothing is retained after a Claude age check. The images and biometric information are deleted, while the outcome and details about the check remain with Anthropic.